One shared settings file feeds all the workers at a car-rental company, and it says `10` for how often fleet notes may be saved. The workers are written in Python, TypeScript, and Go, so a developer checks whether that number can be passed straight through.

It can't. In Claude Managed Agents (beta), the `EnvironmentWorker` sync interval, the shortest gap between two memory store syncs in a self-hosted sandbox, is written differently in each SDK. Ten seconds looks like this:

| SDK | Option | Value |
| --- | --- | --- |
| Python | `memory_sync_interval` | `10` |
| TypeScript | `memorySyncIntervalMs` | `10_000` |
| Go | `MemorySyncInterval` | `10 * time.Second` |

Only Python takes the bare number as seconds, so the TypeScript and Go workers must convert it first. In every SDK the default is 15 seconds and the minimum is 5 seconds.